**Backoff loop spinning on a Claude Opus 5.6 thinking error**

*I wrap every Claude API call in exponential backoff. One request has failed with "bound to a different conversation" on each attempt. Longer waits?*

Waiting does nothing here. That 400 means a thinking block no longer matches the system prompt, tools or earlier messages it was produced under, and an identical body fails every time. Change the request in one of two ways:

1. Remove the named thinking block and all later ones (every one, if the history has `role: "system"` messages or consecutive same-role messages), then retry once.
2. Resend with `thinking.block_binding.prefix_mismatch_behavior: "drop_block"` under beta `thinking-binding-controls-2026-08-01`.

Afterward, fix the harness code that edits history.